# Glossary: access terms in the Plugins API

The Plugins API manages plugins, the packages that extend Claude for an organization's members. It serves Claude Enterprise organizations only; Claude Platform (Claude Console) organizations and organizations with HIPAA readiness enabled cannot use it.

**Scope.** A permission carried by an API key. Four scopes apply to this API, and one key can hold several of them.

**`read:plugins`.** Opens every `GET` endpoint, archive downloads included, and marketplace validation.

**`write:plugins`.** Opens every `POST` and `DELETE` endpoint, marketplace validation among them. It grants no reads.

**`read:org_audit`.** A read-only scope built for security-audit integrations. It reaches all Plugins API `GET` endpoints, archive downloads included, and also the read endpoints of User management and the Compliance API. Writes are outside it.

**`read:compliance_org_data`.** The Compliance API's read-only scope. It opens the Plugins API's `GET` endpoints while the Compliance API is on.

**Marketplace validation.** A check of marketplace content before the marketplace is connected. Either `read:plugins` or `write:plugins` is enough. A key limited to `read:org_audit` or `read:compliance_org_data` cannot validate.

**`organization_id`.** The query parameter that names a linked organization to read. Its value is the organization UUID displayed in claude.ai's settings, or the `org_`-prefixed form of that ID. Anything else is rejected with `400`.

**Key with no organization of its own.** A key that has no default organization to read, and therefore must always send `organization_id`. While the Compliance API is off, every request from such a key returns `404`. Other keys that hold `read:compliance_org_data` without `read:plugins` or `read:org_audit` get `400` on `GET` requests in the same situation.